The clinical-trial-protocol skill in Anthropic's anthropics/healthcare repository splits device studies under 21 CFR 812 into two classes in its Section 10.6 guidance. Significant Risk (SR) devices are implants, life-support devices, or devices of substantial diagnostic/therapeutic importance. They need a full investigational device exemption (IDE), with FDA and institutional review board (IRB) approval, investigational labeling, annual FDA reports and safety reports. Non-Significant Risk (NSR) devices are those that do not meet the SR criteria. They follow an abbreviated IDE with IRB approval only, although FDA may audit.